Two partners at a small advisory firm disagree about the document they are preparing for a client's sale. One wants to include everything they have learned about the business, and the other wants something buyers can finish over lunch. They need a target length.

The cim-builder skill, which Anthropic publishes in the Investment Banking plugin of its anthropics/financial-services repository, sets the total length of a Confidential Information Memorandum (CIM) at 40-60 pages. Its reasoning addresses both partners: "enough detail to inform first-round bids, not so long buyers won't read it".

Buyers need sufficient detail to make their first-round bids, which argues against a very short document. They also have to read it, which argues against an exhaustive one. Under the skill, detailed financials also have a home outside the main document, in a separate Excel appendix.